**My test suite takes minutes. What do I return to Claude in the meantime?**

Return a running result immediately: a `tool_result` with `"status": "running"`. Anthropic's async tool loop tutorial for the Claude Messages API does this for its slow tool, `run_tests`. The Python code submits the work to a background executor and answers at once:

```python
return {
    "type": "tool_result",
    "tool_use_id": tool_use_id,
    "content": f"Started the tests of {package}. They are still running.",
    "status": "running",
}
```

The final outcome goes out afterward as a late result.

The quick tool, `list_packages`, skips that step. Its call gets a final result (`"api, web"`) right away, even with tests in progress. You write this loop against the API directly, because the SDK's tool runner doesn't support async tools.